A plumbing contractor reads a morning summary that says some invoices are overdue, and she still has no idea whom to phone first. The business-pulse skill, which builds a one-page business snapshot in Anthropic's small-business plugin (GitHub repository anthropics/knowledge-work-plugins), is written to prevent that kind of line. It tells Claude that every risk entry must name a specific record and a next step. The skill calls "some overdue invoices" useless and gives this contrasting example as actionable: "USD 3,400 from Acme Corp, 47 days overdue, no response since Mar 12". That entry supplies the amount, the customer, the number of days overdue and the date of the last response, so the contractor can see which account needs attention and act on it.